The legacy billing tools at a coworking-space operator were switched off last week, but the Kubernetes release that gave Claude a private path to them still runs. A platform engineer has the ticket to remove it completely, credentials included.

This is a Helm-deployed MCP tunnel on Claude Platform, a feature in research preview, and decommissioning it takes three steps in order. The engineer begins by stopping the tunnel stack:

```bash
helm uninstall mcp-tunnel -n mcp-tunnel
```

Next comes the Claude Console, where the tunnel is archived from the **MCP tunnels** list. Archiving invalidates the tunnel token and detaches the domain. The last step deletes the stored credentials:

```bash
kubectl -n mcp-tunnel delete secret \
  mcp-tunnel mcp-tunnel-token mcp-tunnel-cert \
  --ignore-not-found
```

The command lists three Secret names because programmatic setup creates a single Secret named after the release, whereas a setup without programmatic access uses the hand-made `mcp-tunnel-token` and `mcp-tunnel-cert`.